**Q: Is a Linked billing app open to all customers the moment it's created?**

No. Every new app for Linked billing, the beta that bills Claude usage to a customer's own Claude organization, begins in testing. While it's in that state, the only people who can link it are those on the app's **Test users** list in the Claude Console. Anyone outside that list has to wait until you publish the app and it goes live.

So if a prospective customer can't link a freshly created app, check whether it is still in testing. Either add that person to **Test users** or publish the app when your integration is ready.